Claude Platform on AWS sign-up, done through the AWS Console, always provisions a new Anthropic organization tied to your AWS account. That organization is separate from any your company already has with Anthropic, including Claude Enterprise organizations procured through AWS Marketplace. No in-place conversion exists: an existing organization, such as a first-party Claude API organization, can't become a Claude Platform on AWS organization.